**Half a login is not a result**

"I typed my password and it was accepted, so we're done?" asks a developer at a veterinary clinic chain. She has put an appointment-booking MCP server behind an MCP tunnel in Claude Enterprise, and she stopped at the screen that asked her to grant access.

The OAuth check isn't finished at that point. A member testing the connector, which is the entry in claude.ai that links Claude to the MCP server, does two things: signs in, then approves access. Once both are done, claude.ai shows the connector as connected, and that status is the passing result.

She starts again from her own connector settings in claude.ai, on a device that can reach the authorization endpoint (the identity provider's sign-in URL). She signs in and approves access, then checks that the connector shows as connected.